**Q: If I ask Claude to audit my Google Ads account with the Markifact plugin, what kind of result comes back?**

That request is what the `google-ads-audit` skill is for. The skill is included in Google Ads by Markifact, Markifact's plugin in the Claude marketplace, and it is meant to be used when the user asks to audit a Google Ads account. It runs a full Google Ads audit through Markifact and scores 52 Google Ads audit checks. Each check is scored as Pass, Evaluate or Fail, and account settings is among the areas that the checks span.